While building developer tooling, Kwame often opens a second, interactive Claude Code session from inside one that is already running. He wants that inner conversation and the prompts he typed in it to be kept, and he has been copying them into notes to be safe.

The environment variable `CLAUDE_CODE_FORCE_SESSION_PERSISTENCE` covers this case. With the value `1`, Claude Code saves an interactive session and its prompt history as usual when that session is started inside another Claude Code session. He sets it in the shell from which the inner session launches:

```bash
export CLAUDE_CODE_FORCE_SESSION_PERSISTENCE=1
claude
```

Since he nests sessions most days, he could instead put it under the `env` key in `~/.claude/settings.json`, where it applies every time `claude` runs.